**When Rewind brings back only the conversation**

Rewind in a local Code session of Claude Desktop can return the conversation to an earlier point while leaving the files unrestored. That happens when the session saved no file snapshots. Beginning with v7.37095.0, released on 2026-11-24, local sessions stopped saving snapshots wherever Claude Code's managed settings had `fileCheckpointingEnabled` set to `false`.